Multi-agent coordination patterns differ in how they handle context boundaries and the flow of information, so picking one is tied to how work is split among agents. Anthropic's position, restated in its April 2026 post on these patterns, is that the split should follow the context each agent requires and not the kind of task it performs. The name Anthropic gives this principle is context-centric decomposition.